**My framework appends a reminder to every user message. Now mixed tool turns 400.**

*Middleware adds a text block saying "Be concise" at the end of each user message. Requests die when `web_fetch` and my tool get called together.*

The reminder causes it. In a turn mixing a server tool with your client tool, any block placed after the `tool_result` blocks tells the Claude API that the assistant turn is over. A server tool that Claude called directly is still waiting at that point, so the turn closes with an unresolved call, and you get a 400 `invalid_request_error`:

```text
`web_fetch` tool use with id `srvtoolu_01HxbWnMRmbWyMfUtJKC45rA` was found without a corresponding `web_fetch_tool_result` block
```

Make the middleware skip messages that carry tool results, so they contain `tool_result` blocks and nothing else.